**Decision guide: choosing how to select an `ant` profile**

The `ant` CLI for the Claude API stores named profiles, each holding settings and credentials. There are three ways to pick one, and they suit different situations.

| Need | Command |
|---|---|
| Change the default | `ant profile activate <name>` |
| One command, by flag | `ant --profile <name> models list` |
| One command, by variable | `ANTHROPIC_PROFILE=<name> ant models list` |

**Activate** a profile when you'll be working in it for a while. Run `ant profile list` first if you need to see what is available. The other two forms leave the default untouched.

**Prefer the flag** when a leftover `ANTHROPIC_API_KEY` or `ANTHROPIC_AUTH_TOKEN` might be exported. Such a variable overrides profiles, which is the top authentication trap in `ant`. From version 2.17.0, a profile given through `--profile` is exempt, while activated profiles and `ANTHROPIC_PROFILE` still lose. Before 2.17.0, no profile wins. A stderr note flags the override, and `ant auth status` names the winning source.

**Use the variable** with care over spelling. Current Claude SDKs treat an `ANTHROPIC_PROFILE` that names a nonexistent profile as an error and don't move on to another credential. The TypeScript and PHP SDKs before 1.0 are the exceptions, since they skip it.

**Workload Identity Federation**, the authentication route for non-interactive workloads such as CI, has a rule of its own. If the federation rule requires a workspace ID, put `workspace_id` in a federation profile and point `ANTHROPIC_PROFILE` at that profile. When no profile is in use, `ant` leaves `ANTHROPIC_WORKSPACE_ID` out of the exchange.